**Q: I always reach for `echo -e` when I need escape sequences. That's the right tool for printing a link in my Bash status line for Claude Code, isn't it?**

`printf '%b'` is the safer choice. It handles backslash escapes more dependably than `echo -e` when the script runs under different shells, and a clickable link depends on those escapes. Links in the Claude Code status line use OSC 8 codes, where `\e]8;;URL\a` opens the link and `\e]8;;\a` closes it. Print the line like this:

```bash
printf '%b' "[$MODEL] 🔗 \e]8;;${REMOTE}\a${REPO_NAME}\e]8;;\a\n"
```

`MODEL` is the model's display name from the JSON that Claude Code sends on stdin, `REMOTE` is the repository's HTTPS URL, and `REPO_NAME` is the text shown as the link.